# Deciding whether the Pmitz plugin fits your task

The Pmitz plugin in the Claude Marketplace brings three things to an application: subscription plans, feature access and usage limits. Three checks show whether it suits the work in front of you.

## Check the kind of change

Inside the plugin is an item named `pmitz`, written in lowercase, which implements those plans, access rules and limits in an application with Pmitz. Its description says to use it when you are adding or changing any of the following:

- plan entitlements
- quotas
- seat limits
- usage tracking

Both new work and revisions count. Introducing a seat limit for the first time falls within the stated use, and so does altering a quota that already exists.

## Check the application's setting

Embedded Java is a setting that the `pmitz` description names. If your application uses Pmitz in embedded Java, it matches that description directly. At the level of the whole plugin, the Marketplace listing says the work can be done on your own server or in a sandbox.

## Check where each component operates

The plugin includes two components that operate in different places.

| Component | Where it runs or connects |
|---|---|
| Pmitz Local | It runs on your computer. |
| Pmitz Sandbox | It connects to pmitz-mcp.web.app. |

Pmitz Local is the one that executes on your own machine, while Pmitz Sandbox is the one tied to the address pmitz-mcp.web.app.